Why is the newest score pale grey? A developer tuning the email drafter for a moving company's price estimates asks this after opening `report.html`, where the latest variant sits a little above the baseline but carries a small badge reading "within noise".

Nothing failed to load. Claude Platform's hillclimb report styles a score this way when its `SplitScore`, the object holding a result for one data split, has `significant` set to `false`:

```json
{ "score": 0.74, "ci_lo": 0.66, "ci_hi": 0.82, "n": 50, "significant": false }
```

The flag is measured against the baseline, the first entry in `variants`. Grey plus the badge means that the score is not significant compared with that baseline, so the small lead does not yet show that the new drafter is better. Authors of custom adapters get the same styling by setting `significant: false`.